**When every row shows the same number**

Suppose the `latency_s` column in an eval of a Claude app holds one nonzero figure repeated from the first case to the last. Being nonzero does not clear it. Uniformity of that kind seldom comes from actual measurement; more likely the runner read the wrong field name or substituted a default after something failed. This pattern, a metric that is a flat constant across all cases, should be investigated just as a `$0.00` cost would be.